**Comparison: two descriptions within CREparser Lease Abstraction**

The Claude marketplace entry for the CREparser Lease Abstraction plugin describes its lease work twice, once for the plugin as a whole and once for a component called `lease-abstraction`. That component is one of two that come with the plugin. The other is Creparser Leases, whose entry says that it connects to `mcp.creparser.com`.

| Point | Plugin summary | `lease-abstraction` description |
|---|---|---|
| Action | Abstract | Abstract and review |
| Input | Commercial real estate leases | Commercial real estate lease PDFs "(and amendments)" |
| Output | Key terms, rent schedules, critical dates and risk flags | Key terms, rent schedules, critical dates and risk flags |
| Tracing a term | "linked to its highlighted clause in the PDF" | "cited to its highlighted clause" |
| Stated means | None named in the sentence | "using CREparser" |

Abstracting here means turning a full lease into sorted, extracted information. Both descriptions agree on what that information is: the four output categories match exactly, and each promises that every term points back to a highlighted clause.

The component's description is the more detailed of the two in three respects. It adds review to abstraction, it names amendments as input alongside the lease PDFs, and it says that the work is done with CREparser. Someone who holds both an original lease and a later amendment will therefore find amendments mentioned in the `lease-abstraction` description, not in the plugin's one-sentence summary. All of these statements are the listing's own account of the plugin.